**A secret was saved to memory: overwrite, then scrub**

When a secret leaks into a live memory in a Claude Managed Agents memory store (beta), editing the memory leaves the earlier version in history, and that version can't be scrubbed while it is still the memory's current head. The fix has two stages, shown in Python with `version_id` identifying the version holding the secret:

```python
client.beta.memory_stores.memories.update(
    memory_id=mem.id,
    memory_store_id=store.id,
    content="Always use tabs, not spaces.",
)
client.beta.memory_stores.memory_versions.redact(
    version_id,
    memory_store_id=store.id,
)
```

Deleting the memory can replace the first stage. PII removal and user deletion requests use the same `redact` call.